**A sandboxed server that other commands can't reach on Linux**

On Linux, a server started by one sandboxed Claude Code command is reachable from that command alone, so a separate command cannot connect to it. On November 16, 2026, Claude Code 2.1.326 made this limit explicit for Claude by adding it to the Linux sandbox instructions, the guidance Claude receives about working inside the sandbox.